A hobbyist programmer shelved his trip-planning app after AI tools kept stalling on the routing logic, and he asks whether anyone has seen a model get past that kind of wall. Alexandre Pesant, engineering lead at Lovable, reported a similar experience in Anthropic's February 9, 2026 article. His stress test during early access was a side project with complicated subway mapping and itinerary logic, where he had hit a wall with previous models. With Claude Opus 4.6 and max effort turned up, the model pushed past the point where he expected it to stall. "It went further than others," he said. Pesant also said that with the model able to use the browser and test on its own inside Lovable, "you can feel a difference in autonomy."